**Q: For the `bash` tool in Managed Agents, setting the timeout to zero means no time limit, doesn't it?**

It doesn't. In the `agent_toolset_20260401` toolset of Anthropic's beta Managed Agents API, a `timeout_ms` of zero has the same effect as omitting the field: the call uses the runner-wide tool timeout, the default that the runner applies to tools.

The `timeout_ms` input is an optional number giving a per-call timeout in milliseconds, and its minimum is 0, so negative values fall outside the allowed range. To give one call its own limit, supply a positive value. This input allows the command 30,000 milliseconds, or 30 seconds:

```json
{"command": "ls", "timeout_ms": 30000}
```